When the requirement is an open-source tool to observe and evaluate agents that run on Claude, the matching entry among Anthropic's tracing partners is Langfuse. When the requirement is an agent engineering platform, the entry is LangSmith. Both accept the OpenTelemetry Protocol (OTLP), so the OpenTelemetry traces (complete request records) that the Claude API and the Anthropic SDK produce can be viewed in whichever one a team uses.